**Applying an identity provider group change right away in Claude Enterprise**

Suppose an admin removes someone from a group in the company's identity provider to revoke a Claude feature. In a Claude Enterprise organization whose groups come from the identity provider through SCIM, the permission is removed only when the next sync runs. An admin who doesn't want to wait for the schedule can open Organization settings, go to Groups, and click "SCIM sync," which starts the sync on the spot.